A technical writer's assistant keeps confusing two documents with similar titles, and the app's developer, Lena, has been guessing file formats from their names. Resources in the Model Context Protocol (MCP), the read-only data a server offers as context, address both problems. Every resource has a unique URI, such as `file:///path/to/document.md`, so each document has an unambiguous identifier. A resource can also declare its MIME type, a label for the content's format, so the content is handled appropriately.

When Lena's application reads a resource, a content item can look like this one from a calendar server:

```json
{
  "uri": "calendar://events/2027-06",
  "mimeType": "application/json",
  "text": "{\"busy\":[{\"startDate\":\"2027-06-03\",\"endDate\":\"2027-06-04\"}]}"
}
```

The unique URI applies to every resource, while declaring a MIME type is optional.